**Getting a Zoom Meeting SDK Electron App Loaded and Into a Meeting**

The Zoom plugin is a Claude plugin for planning, building and debugging Zoom integrations. It lives in the partner-built folder of the anthropics/knowledge-work-plugins repository on GitHub. Among its references for the Zoom Meeting SDK on Electron is a troubleshooting page titled "Common Issues", at `partner-built/zoom-plugin/skills/meeting-sdk/electron/troubleshooting/common-issues.md`. That page sorts problems into four categories: the SDK initializes but join fails, native addon load failures, callback silence or partial feature behavior, and raw data instability. The steps below work through the first two.

**If a native addon fails to load.** A native addon is a compiled module that the app loads at runtime. The plugin's advice has three steps:

1. Check Electron/Node ABI compatibility. ABI stands for application binary interface.
2. Rebuild the native modules for the Electron version your app uses.
3. Confirm that the platform binaries are present in the package/runtime paths.

**If the SDK initializes but joining a meeting fails.** Here initialization has succeeded and the failure comes at the join. The plugin recommends three checks:

1. Verify that the auth callback reported success before the app attempts to join.
2. Validate the format of the meeting number and the passcode.
3. For the start flow, confirm the role and the host-specific fields.

Each of the two lists is tied to its own symptom in the "Common Issues" page: the ABI, rebuild and binary checks belong to addon load failures, while the auth, format and role checks belong to the case where initialization works and the join does not.